`asyncio.create_task` and `asyncio.shield` work as a pair in Anthropic's sample Python webhook handler for self-hosted Claude Managed Agents workers (beta). The first runs `run_queued_work()`, the coroutine that drains the queue, as a task. The second keeps a dropped or timed-out delivery from canceling the work item, which leaves cancellation to the handler's `shutdown()` function. An `asyncio.CancelledError` produces a 503.

```python
task = asyncio.create_task(run_queued_work())
inflight.add(task)  # the set of tasks that shutdown() cancels
task.add_done_callback(inflight.discard)
try:
    await asyncio.shield(task)
except asyncio.CancelledError:
    return {"status": "shutting down"}, 503
return {"status": "ok"}, 200
```